On Monday morning, an internal sales research bot stops working. Every Messages API request that includes the `web_fetch` tool now returns a 400 `invalid_request_error` stating that web fetch is not enabled, although nobody changed the code.

That error is what a request gets when web fetch, the tool that lets Claude retrieve webpages and PDFs, has been switched off for the organization. An organization admin controls this on the Capabilities page of the Claude Console, at https://platform.claude.com/settings/capabilities. While the setting is off, including the tool makes the request fail.

The developer can ask an admin to turn web fetch back on, or remove the tool from the request. If the admin's aim was only to limit which sites are reachable, the same page offers a narrower option: with web fetch on, the admin can set allowed or blocked domains for it.